**Q: I restrict `web_fetch` with `allowed_domains` in the Claude Managed Agents toolset. Can I put the same setting, plus a `type`, on an MCP tool's config entry?**

No. An entry in the `configs` array of an `mcp_toolset` (the toolset for an MCP, or Model Context Protocol, server) takes exactly three possible fields: `name`, `enabled` and `permission_policy`. It has no `type` field, and it accepts none of the web settings, such as `allowed_domains` or `blocked_domains`, that `web_search` and `web_fetch` take in the built-in agent toolset.

```json
{ "name": "<tool name>", "enabled": true, "permission_policy": { "type": "auto" } }
```

For `name`, use the bare tool name exactly as the MCP server reports it.